# Timeline: model and context changes in Claude Code 2.1.49 to 2.1.68

Claude Code, Anthropic's agentic coding tool for the terminal, changed its model options several times across these releases.

**2.1.49.** The changelog announced that Sonnet 4.5 with 1M context was being removed from the Max plan. Its replacement was Sonnet 4.6, which now had 1M context of its own, and users were asked to switch in `/model`. For developers building on the SDK, model info gained three fields that let consumers discover model capabilities: `supportsEffort`, `supportedEffortLevels` and `supportsAdaptiveThinking`.

**2.1.50.** Opus 4.6 in fast mode gained the full 1M context window. The same release added a way to turn large windows off: the `CLAUDE_CODE_DISABLE_1M_CONTEXT` environment variable disables 1M context window support.

**2.1.68.** Three model-related changes arrived together.

- Opus 4.6 began defaulting to medium effort for Max and Team subscribers. The changelog says that medium effort "works well for most tasks" and calls it "the sweet spot between speed and thoroughness." The setting can be changed anytime with `/model`.
- The "ultrathink" keyword was re-introduced. It enables high effort for the next turn.
- Opus 4 and Opus 4.1 were removed from Claude Code on the first-party API. Users who had pinned either model were automatically moved to Opus 4.6.

The two removals differed in scope and in what they asked of users. The Sonnet 4.5 notice concerned the 1M-context option on the Max plan and came with a request to switch by hand. The Opus 4 and 4.1 removal concerned the first-party API and moved pinned users without any action on their part.